Three failures split two-to-one do not amount to a pattern, and a root-cause report should state that in plain words. A related caution applies when defects appear to group around one operator: an inquiry that ends at an individual has usually quit one question too soon, so the report describes the pattern and leaves the person unnamed. These two cautions about clustering are written as instructions to Claude in the Claude for Manufacturing plugin's `root-cause-capa` skill.